# Code review: tracking subagents with the TypeScript Claude Agent SDK

The submitted loop logs when Claude delegates to a subagent (a separate agent instance invoked through the Agent tool) and should save the subagent's ID for a later resume.

```typescript
for await (const message of query({ prompt, options })) {
  const msg = message as any;
  for (const block of msg.message?.content ?? []) {
    if (block.type === "tool_use" && block.name === "Agent") console.log("Subagent invoked");
  }
  if ("session_id" in message) sessionId = message.session_id;
}
```

**Match both tool names.** The check works on current SDK versions only. Older versions named the tool `"Task"` in these blocks, so the condition should be `block.name === "Task" || block.name === "Agent"`.

**Say which subagent ran.** The log line is the same for every delegation. Print `block.input.subagent_type`, the field of the tool input that identifies the invoked subagent.

**Capture the agent ID.** Nothing reads the `agentId:` text that the Agent tool result carries. Serializing the content and matching a pattern is simpler than walking nested block types:

```typescript
import { type SDKMessage } from "@anthropic-ai/claude-agent-sdk";

function extractAgentId(message: SDKMessage): string | undefined {
  if (message.type !== "assistant" && message.type !== "user") return undefined;
  const content = JSON.stringify(message.message.content);
  const match = content.match(/agentId:\s*([\w-]+)/);
  return match?.[1];
}
```

Call it on each message and overwrite the saved value only when it returns one.

**Handle the throw.** A single-shot `query()` yields an error result and then throws, which would skip the resume code below this loop. Wrap the loop in try/catch and declare `sessionId` and `agentId` outside it. Whatever the loop captured before the exception remains usable.